Reviewing a pull request for a museum's virtual-tour app, a senior developer wants to check that the explicit cleanup path in a C++/CLI wrapper reuses the fallback cleanup code and doesn't leave extra work for the garbage collector.

The IDisposable pattern in the UI Integration Guide for Zoom Video SDK Windows, from the Zoom plugin in anthropics/knowledge-work-plugins, gives a reference destructor. It is the member that C#'s `Dispose()` or a `using` statement calls:

```cpp
~ManagedWrapper() {
    if (!m_disposed) {
        this->!ManagedWrapper();  // Call finalizer logic
        m_disposed = true;
        GC::SuppressFinalize(this);  // No need for finalizer now
    }
}
```

There are four steps to look for. The destructor checks the `m_disposed` flag, runs the finalizer logic through `this->!ManagedWrapper()`, sets the flag to true, and calls `GC::SuppressFinalize(this)`, because the finalizer is no longer needed once cleanup has been done.